**Q: I'm brand new to Zoom development and I keep seeing a "key" and a "secret" mentioned for the Meeting SDK. I'm guessing I need both, and that they're in the same place somewhere on Zoom's site. Is that right?**

Yes on both counts. The Meeting SDK environment-variables reference in the Zoom plugin for Claude (in Anthropic's knowledge-work-plugins repository) marks `ZOOM_SDK_KEY` and `ZOOM_SDK_SECRET` as required, and it gives the same location for each: Zoom Marketplace -> Meeting SDK app -> App Credentials.

They do different jobs. `ZOOM_SDK_KEY` is the Meeting SDK signature issuer identity, while `ZOOM_SDK_SECRET` is the secret used to generate the signature. The reference also warns never to expose `ZOOM_SDK_SECRET` in frontend or mobile clients.